**`anthropic-java` 3.27.0 and OpenTelemetry in Gradle**

`anthropic-java`, in the group `com.anthropic`, is the dependency to add for OpenTelemetry tracing with the Anthropic Java SDK. A build file that already declares it updates it to version 3.27.0 or later. In Gradle:

```kotlin
implementation("com.anthropic:anthropic-java:3.27.0")
```

Applications that don't use the OpenTelemetry SDK yet also add `io.opentelemetry:opentelemetry-sdk` and `io.opentelemetry:opentelemetry-exporter-logging`, taking the latest Maven Central version of each. These provide the OpenTelemetry SDK with a console exporter that prints spans.